In a notebook, a data engineer at a genealogy research app is assembling raw HTTP calls to confirm that a historical society has registered its storage bucket. The Anthropic Python SDK is already installed, but she hasn't found a matching method on the client.

The method sits under `beta`. Buckets registered for Enterprise Frontier Safeguards (EFS) on Claude Platform are called External Storage in the Admin API, and the Python SDK lists them like this:

```python
client = anthropic.Anthropic()

storages = client.beta.organization.external_storage.list(
    user_profile_ids=["uprof_011CZkZCu8hGbp5mYRQgUmz9"],
)

for storage in storages:
    print(storage.id)
```

She replaces the sample value with the society's user profile ID; `user_profile_ids` takes up to 10 IDs. The returned `storages` can be looped over directly, and `storage.id` gives each item's ID. The underlying endpoint is `GET /v1/organizations/external_storage`.